**Giving a Claude conversation a better title**

A chat about planning a trip may carry a title that is hard to recognize later. In the Claude app, the way to change that title begins inside the chat itself. With the conversation open, the user clicks its current name at the top of the screen. Options for that conversation then appear, and the entry that changes the title is "Rename".